A developer working in Claude Code may want a review of uncommitted edits on the local machine, of how the current working branch differs from a base branch like main, or of a diff or patch file that stands on its own. Each of those three cases matches one of the three review modes supported by Optibot Code Review, an AI-powered code review plugin for Claude Code.